**`tab_id` in browser `find`, `form_input` and `get_page_text` inputs**

`tab_id` is an optional field, a string or null, in the inputs of three browser toolset actions in the Claude Messages API: `find` (locates elements from a description), `form_input` (sets a form element's value) and `get_page_text` (returns visible page text). It names the tab to act on. When the field is omitted, the action defaults to the active tab.

```
tab_id: optional string or null
```